Sentences of 12–22 words, each holding a single idea in the active voice, are the target when a part of a trial forecast report is rewritten. Filler adverbs are left out, and an abbreviation gets one definition, given in place. Lists of facts, groundings or options become bullets of one complete sentence apiece, with running prose reserved for passages where an argument requires it. Claude takes these style rules from `copyedit_section.md`, the copy-editing prompt of Anthropic's Clinical Trial Forecast skill.